**Images, PDFs, caching: covered in Claude Academy's Bedrock course or not?**

All three are covered. Look in the "Features of Claude" part of "Claude with Amazon Bedrock", which has six lessons: extended thinking, image support, PDF support, citations, prompt caching and the rules of prompt caching. Caching gets two of the six, one on prompt caching in general and a separate one titled "Rules of prompt caching". This part comes after Retrieval Augmented Generation and before the Model Context Protocol, and a quiz on features of Claude follows the last lesson.